**`connections.connectMs`**

`connections.connectMs` is the field in an MCP Inspector load-test summary that holds the connect times of the sessions opened by `--load-connections`, a flag for HTTP and SSE servers that opens several independent connections. Those times get their own field because all connections are established before the run's clock starts. Call latency therefore contains no session setup time.